A backend developer named Kofi is writing a cleanup function for a logistics company that runs Claude Managed Agents sessions on Amazon Bedrock. His first draft tries to pass the target in a JSON body, and he wonders where the identifier actually belongs.

For the beta Delete Session (Amazon Bedrock) endpoint of the Claude API, it belongs in the URL. The endpoint has exactly one path parameter, `session_id`, a string that is the unique identifier of the session to delete. Kofi substitutes it into the route `/anthropic/v1/sessions/{session_id}` and sends the request with `DELETE`:

```
DELETE /anthropic/v1/sessions/sesn_011CZkZAtmR3yMPDzynEDxu7
```

The session named in that path is deleted permanently, so his function takes care to insert the right value.